When Claude should see a Model Context Protocol (MCP) resource as part of a message, the resource has to become a Claude API content block, and the Anthropic SDK has a client-side helper for that. Go calls it `mcp.ResourceToBlock(resource)`. Java and Ruby use a plural name: `BetaMcp.mcpResourceContents(resource)` and `Anthropic::Mcp.resource_to_contents(resource)`. The remaining languages say "to content": `mcpResourceToContent(resource)` in TypeScript, `BetaMcp.ResourceToContent(resource)` in C#, `BetaMcp::resourceToContent($resource)` in PHP and `mcp_resource_to_content(resource)` in Python.